**Briefing: personal, project and shared customization in Claude Code**

A Claude Code customization can serve one person, one team's codebase, or several teammates and projects. Anthropic's article on steering Claude Code, published June 18, 2026 and written by staff member Michael Segner, addresses each case.

*One person.* All of the file-based methods for instructing Claude Code come with a user-level counterpart. That counterpart is loaded for every Claude Code session, regardless of which repository the user is working in. For personal preferences the article recommends local files, and its example is "always use semantic commit messages". It lists writing such preferences into a project-level CLAUDE.md, the instruction file for a repository, among the habits to reconsider.

*One codebase.* Project-level files should be kept for preferences that meet two conditions together: they are team-wide, and they are specific to a given codebase.

*Several teammates or projects.* A plugin is a bundle of customizations. After getting a few of them working, a user can package many as a plugin so that teammates or other projects receive a coherent setup. The article names four kinds that can be bundled:

- Skills, which hold procedural workflows such as deploy or release checklists.
- Subagents, markdown files in `.claude/agents/` that define isolated assistants for side tasks.
- Hooks, which are user-defined commands, HTTP endpoints or LLM prompts that fire on lifecycle events.
- Output styles, files in `.claude/output-styles/` that inject instructions into the system prompt.